**Q: No DeviceCheck or Play Integrity for us. Anything else against localhost impersonation of an MCP client?**

You can raise the attack's cost without eliminating it. SEP-991, a Model Context Protocol (MCP) proposal created 2025-07-07, describes an option for clients using Client ID Metadata Documents (JSON descriptions hosted at an HTTPS `client_id` URL): JWKS plus short-lived JWTs signed by a server-side component that the client developer hosts. That component can attest to the client's identity through mechanisms other than platform-specific ones, such as the client's standard login flow.

Short-lived JWTs reduce the risk of credential compromise and replay, but some risk remains, because an attacker could still proxy requests to the legitimate client's signing endpoint. SEP-991 is Final and kept as a historical record; see the current MCP specification for authoritative requirements.